Twenty staff members, twenty expense lookups, twenty trips through the model: that is the traditional route to learning who overspent, and it fills Claude's context with thousands of line items totaling hundreds of kilobytes. A shorter path has Claude write one script that fetches every record and reports back just the people above their limits, leaving a few lines to consider. On the Claude API this is called programmatic tool calling, and it runs on the code execution tool at version `code_execution_20260120` or newer.